**What exactly changes in my `tools` list when a tool should be callable from code Claude writes?**

Two things change. The tool's definition gains an `allowed_callers` field, which names the contexts that can call it, and the same request must also list the `code_execution` tool, at version `code_execution_20260120` or later. This Claude API feature is called programmatic tool calling, and it needs a supported model such as `claude-opus-5-6`; Claude Haiku 4.5 accepts that tool version but doesn't support the feature. The list you pass to the Python SDK's `client.messages.create` looks like this:

```python
tools = [
    {"type": "code_execution_20260120", "name": "code_execution"},
    {
        "name": "query_database",
        "description": "Execute a SQL query against the database",
        "input_schema": {
            "type": "object",
            "properties": {"sql": {"type": "string"}},
            "required": ["sql"],
        },
        "allowed_callers": ["code_execution_20260120"],
    },
]
```